With customer-managed encryption keys (CMEK), Anthropic still stores both parts of a Security posture attestation in claude.ai, the record of how an organization stands on a security control, but encrypts just one part with the organization's key. The comment, the written answer saved with the attestation, is encrypted with that key. The fields, including the control, the value and the attesting account, are not. Timing matters too: the key might not take effect as soon as it is set up, and a comment saved before then stays under Anthropic's key.